*Measured*, as a tag on a diff from a measured latency search (many changes to a Claude API workload compared on an eval), says that the change has met the eval. It says nothing about whether the change won. Three statuses from the options table can lead to it: kept, dropped and can't tell. A dropped change that has met the eval is *measured*, and so is one whose outcome was can't tell, on the same terms as a kept change. Before meeting the eval, any of the three is tagged *quality not checked*.